Bongani juggles several long refactoring tasks and tracks them in a personal to-do file. Each time he returns to one, he scrolls through past Claude conversations in VS Code to find the right one. He would prefer a link beside each task that goes straight to its conversation.

The Claude Code VS Code extension's URL `vscode://anthropic.claude-code/open` accepts an optional `session` query parameter, which holds the ID of a Claude Code session to resume. He stores links of this shape, with the real ID in place of the placeholder:

```text
vscode://anthropic.claude-code/open?session=<session-id>
```

The session is resumed from the folder open in VS Code, so Bongani opens the task's folder first. If the session isn't found, a fresh conversation starts. An empty tab is therefore his cue to check both the ID and the open folder.